System reminders are a possible origin of rules Claude follows in Claude Code that the user never wrote, such as adding a `Co-Authored-By` trailer to a commit. Alongside the user's messages, Claude Code inserts context of its own: the user's CLAUDE.md files, the instructions of the output style, a note that a file Claude edited earlier has since changed on disk, and the commit and pull request attribution lines.